Mariana builds the front end for a small booking company, and her screens are assembled from shadcn/ui components. She wanted to know whether anything in the Claude marketplace could connect her assistant to that component collection.

The listing she was after is called Shadcn UI. It appears among the plugins in the Claude marketplace on claude.com, at https://claude.com/marketplace/plugins/shadcn-ui, and it is a Model Context Protocol (MCP) server for shadcn/ui components. The server's role is to give AI assistants access to those components. On the plugin's page there is an "Add to Claude" button, which opens in a new tab, so Mariana starts from that button to bring the Shadcn UI server into Claude.